Every Monday, a business analyst at a hotel group receives requests from housekeeping, events and purchasing to change their charts. Each group cares about different numbers, and she has become the bottleneck. She wants the departments to maintain their own views.

Base44, an app-building platform powered by Claude and available through the Claude Marketplace, lists self-service reporting among its uses. The listing describes it as giving every department a dashboard that it can update itself. Teams connect to their own data and build views around the metrics they actually track. In the hotel group, the events team would connect its data and arrange its dashboard around its own measures, while purchasing would do the same for different ones. The updating moves from the analyst to the departments themselves.